**Zoom Contact Center on Android has three listener types, right? A service one, a chat one and a video one?**

That matches the Android reference map in the Zoom plugin, a partner-built Claude plugin in the GitHub repository anthropics/knowledge-work-plugins. The map is an index of type and method names in the Zoom Contact Center Android SDK, and its "Listener Types" list has three entries: `ZoomCCServiceListener`, `ZoomCCChatListener` and `ZoomCCVideoListener`.

Their names parallel three of the core types in the same map, `ZoomCCService`, `ZoomCCChatService` and `ZoomCCVideoService`. The map also lists `ZoomCCScheduledCallbackService` as a core type, but its listener list has no entry named after scheduled callbacks.